Keeping an earlier iteration of a design before trying a new approach takes a request in the chat: ask Claude to save the current project, and it confirms the saved location so you can refer back to it. For a step just taken in the editor, Cmd+Z (Ctrl+Z on Windows) undoes it. These options matter because Claude Design, Claude's conversation-and-canvas feature for visual work, doesn't have version history yet.